Because law clinic students ship work product, stripping out safeguards raises the risk that their work reaches a client with no supervisor review. That reasoning backs five protections in Anthropic's legal-clinic plugin: `/memo` is framed as scaffold rather than analysis, `/client-letter` carries "NOT substantive advice", `/client-intake` carries "does NOT decide case acceptance", `/draft` is framed as "NOT final work product", and client-facing outputs follow plain-language standards. The skill `/legal-clinic:customize` describes all five as load-bearing and says they should stay in place.